**Q: I keep bug reports to Claude Code short, like "this isn't working," so I don't overload it. Good habit?**

It works against you, according to Anthropic's guide on scaling agentic coding. The guide calls the problem the "context gap": vague reports such as "This isn't working" or "The button is too big" give the AI nothing to work with, and they lead to wasted iterations and frustrating debugging sessions. Anthropic suggests erring in the other direction, on the side of over-sharing context with Claude, and pairing that context with feedback that is clear and actionable.